A developer who has worked only with Zoom webinars moves on to Zoom Phone. He expects every permission to have a plain form with no suffix, as the webinar scope `webinar:read:registrant` does, and he can't find one for account settings or alerts.

The granular-scopes reference in the Zoom plugin of Anthropic's knowledge-work-plugins repository lists none for those groups. The file maps Zoom API endpoints to granular OAuth scopes, their permission strings. Its Zoom Phone Accounts and Alerts endpoints list only `:admin` and `:master` scopes under the `phone:` prefix, with no unsuffixed base scope. Get alert setting details, for instance, has two entries:

```
phone:read:alert_setting:admin
phone:read:alert_setting:master
```

For any Accounts or Alerts endpoint, he writes the scope with one of those two suffixes. Other Zoom Phone groups can differ: the Audio Library table lists the base scope `phone:read:audio`.